Sign-in rules in Claude for Government run at every sign-in, so they also act on people who already have accounts. Someone who now matches a rule pointing to a different organization is moved the next time they sign in. Two exceptions apply. A Primary Owner is moved only when they are also a tenant administrator and their organization has another active Primary Owner. An account created or linked through SCIM is directory-managed, and only provisioning rules move it.